"Blocked by a spend limit" is the section at the top of Organization settings > Usage in Claude Enterprise. It gives a view of how often members reach their spend limits, the caps placed on usage spending. The section is built for usage-based Enterprise plans. An organization without usage-based seats gets a reduced view, showing only how many members are blocked or near their limit right now.